Tampering with a Claude organization's IP allowlist through the beta Admin API can go unnoticed in several ways. While enforcement is off, a thief with a credential may edit the ranges from anywhere, and the edits apply at the moment of activation, which is why a review comes before turning it on. A write may also shut out your monitoring system, so a 403 there should trigger an alert. Finally, a Claude Console organization can't tell who made a change unless the Compliance API is set up, where every added or removed range is recorded in the Activity Feed.